Accelerating production-ready AI at scale is the goal that one Claude marketplace plugin states for itself, and governed access is the means it names. That access is meant to span an organization's whole IT landscape, which the plugin's listing spells out as "APIs, Agents, MCPs & LLMs", meaning APIs, agents, Model Context Protocol servers and large language models. The product making this claim is the MuleSoft MCP server, listed under the name MuleSoft.